Grace has a Claude agent planning a conference over many hours. She said at the start that the venue needs wheelchair access, yet the agent later proposed a venue without it. Its notes covered the budget and said nothing about access.

Her agent uses compaction, which replaces older messages with a summary from Claude, together with the Claude API's memory tool, which keeps notes in files outside the conversation. Memory can bring back only the details that were saved there. The access requirement was never saved and the summary left it out, so it was lost.

Grace should tell Claude which details to save, for example with this line in her system prompt:

```text
Save each rule and decision for this task in memory.
```

A requirement that is saved as a note stays available for Claude to read after a compaction.